**Enough memory for the outbound gateway**

A price-comparison site runs many sandboxes that fetch store pages through the egress gateway, which carries sandboxes' outbound traffic. Its deploy script always carries over the previous Helm values, and someone trimmed the gateway's memory limit long ago to save cluster space. The team is about to upgrade self-hosted Claude Managed Agents on Kubernetes from 0.17.0 to 0.20.0.

Either habit calls for an explicit setting. When upgrading from 0.17.0 or earlier, set `egress.gateway.resources.limits.memory` to `1Gi` if the upgrade passes `--reuse-values` or if the sandbox values file has a lower limit:

```yaml
egress:
  gateway:
    resources:
      limits:
        memory: 1Gi
```

With less than that, the egress gateway can run out of memory and cut off the sandboxes.